# Following one member's skills through Claude's security scan

Priya belongs to a Claude Enterprise organization with skill and plugin security scanning on. The feature inspects new versions of skills and plugins for signs of misuse. Her organization uses custom roles, which let it choose whose uploads are scanned, and hers are included.

On Monday she uploads a skill that formats the weekly report. It shows **In review**, meaning that the scan is in progress and the skill isn't usable yet. Scans usually need 1–2 minutes. The mark then disappears with no message in its place. That is how a Pass looks, and she can use the skill.

On Tuesday she edits it. Edits that members make for themselves produce a new version, so Claude scans again. This time the skill comes back marked **Caution**, the sign of a Warning result. It remains usable, and a banner tells her to use it only if she trusts the source.

On Wednesday she uploads a second skill, which ends up marked **Not reviewed**. A banner explains that the scan didn't complete. Unlike **Caution**, this state prevents use.

Priya also has an older skill that she created with Claude and saved before November 13, 2026. The organization's scan doesn't cover that version, and it keeps working. Its next version will be scanned, because skills that members save with Claude are scanned at each save for members whose uploads are scanned.